Porting a computer use agent from Claude Haiku 4.5 to Claude Haiku 5.5 touches the headers, the tool list, and the agent loop. Remove the `computer-use-2025-01-24` beta header, and apply the request and loop changes that a migration from `computer_20251124` calls for. Check zoom as well, because it starts enabled, and add this if the environment doesn't implement it:

```json
"configs": { "zoom": { "enabled": false } }
```

The new `tools` entry that replaces the old one is `{"type": "computer_toolset_20260801"}`.